**`global`, `eu` and `us` locations**

`global` and multi-region locations such as `eu` and `us` are the only places where some Claude models are offered on Claude Models on Google Cloud (Google managed). Those models are not available in specific regions, so a model can be missing from the location you pick. If you change your region, for example in Claude Code, verify that your models are available there.